# Code review: a shell profile that routes Claude Code through a local gateway

A teammate proposes these lines for a shared shell profile:

```bash
export ANTHROPIC_BASE_URL=http://localhost:4000
export CLAUDE_CODE_DISABLE_NONSTREAMING_FALLBACK=1
```

**Comment on line 1.** `ANTHROPIC_BASE_URL` makes Claude Code send model requests to this address instead of `api.anthropic.com`. Once the local gateway stops running, requests fail with `Connection refused`, and `curl -I https://api.anthropic.com` will still pass, which hides the cause. Anyone who retires the gateway needs to delete this line, check the `env` block of their settings files for another copy, and launch Claude Code from a new terminal. Running `echo $ANTHROPIC_BASE_URL` shows whether the shell has it set.

**Comment on line 2.** The change description cites `API returned an empty or malformed response (HTTP 200)`. That error appears when Claude Code retries a failed streaming request without streaming and receives a success status with a body that isn't a Claude API message, such as HTML, an empty body, or JSON in another format. The turn then ends with no further retry. Setting the variable to `1` turns off that non-streaming fallback, which fits when only the gateway's non-streaming route is broken. One exception remains: if the streaming endpoint itself returns `404`, Claude Code falls back anyway.

**Question before approval.** Which Claude Code version produced the error? Some LLM gateways label the non-streaming reply with a non-JSON content type such as `text/plain`. Before v2.1.271, a valid API message under such a type also triggered this error. If that describes our gateway, updating to v2.1.271 or later addresses the cause and line 2 may be unnecessary.